**Is there a group in the MCP community that works on agents, and what is it trying to do?**

Yes. The Model Context Protocol (MCP) community has an Agents Interest Group, often shortened to Agents IG. Its group type is Interest Group, and its mission is to make interactions with agent-backed systems interoperable over MCP. In practice the group looks at which gaps in working with agent-backed systems need protocol support. It studies patterns such as agent-as-tool, remote-agent, and supervisor/sub-agent setups. Its attention is on behavior at MCP interoperability boundaries, and the internals of a host or server implementation fall outside its work.